Nutrient PDF Editor is a Claude marketplace plugin whose listed features include filling in PDF forms directly from Claude. Two of its 16 tools are for forms:

- `read_form_fields`
- `update_form_field_values`

As the names indicate, the first reads the fields of a form in a PDF and the second updates the values of form fields.